A support bot on `claude-haiku-5-5` is well into a chat when the application finds that replies should become shorter. Rewriting the top-level `system` field would alter the very start of the prompt and invalidate the cache for everything after it. Typing the rule into a user turn would make it ordinary user text. The Claude Messages API offers a third route that avoids both drawbacks: append `{"role": "system"}` to `messages`. The prompt cache still hits, and the rule is applied as a system instruction. Such an entry is called a mid-conversation system message.